# Comparing the Tool Groups of the Ex Parte Connector

The Ex Parte connector for Claude, which serves Ex Parte Enterprise users researching U.S. patent litigation, names 24 tools on its Claude marketplace listing. Sorting the names by prefix produces two groups of nine and a remainder of six.

**Names that begin with `get_` (nine).** Four carry the name of a participant: `get_party`, `get_attorney`, `get_firm` and `get_judge`. Three are named for a matter: `get_case`, `get_patent` and `get_reexam`. The last two have statistics in their names, `get_reexam_statistics` and `get_ptab_institution_statistics`.

**Names that begin with `list_` (nine).** These listing tools are `list_bookmarks`, `list_case_dockets`, `list_entity_analytics`, `list_entity_cases`, `list_itc_attachments`, `list_law_firm_attorneys`, `list_patent_records`, `list_recent_cases` and `list_reports`.

**Names with neither prefix (six).** The shortest is `find`. Three include the word "context": `load_context`, `read_context` and `read_context_file_page`. The remaining two are `download_document` and `bookmark_status`.

Several subjects appear in more than one group. Cases are named in `get_case` and again in `list_case_dockets`, `list_entity_cases` and `list_recent_cases`. Patents appear in both `get_patent` and `list_patent_records`, while firms and attorneys have `get_firm` and `get_attorney` in one group and `list_law_firm_attorneys` in the other. Bookmarks are split between `list_bookmarks` and `bookmark_status`. Other subjects stay in a single group: both reexam tools start with `get_`, and the only tool with reports in its name is `list_reports`.